Dmitri is on call, the machine serving his team's coding sessions is misbehaving, and he has been copying log fragments into a chat window by hand to ask what they mean.

Claude Code self-hosted environments (public beta on Team and Enterprise plans), which run cloud sessions on runners inside your network, include a doctor subcommand for guided diagnosis. Run on the runner host, it starts an interactive Claude Code session with the runner's logs and state attached:

```bash
claude auth login
claude self-hosted-runner doctor
```

Signing in first on that host lets the session query the environment, its runners and its queued sessions. Without the sign-in, for example when the host authenticates with an API key, the doctor is limited to the local health endpoint, metrics and the runner's log. It reads that log only if Dmitri started the runner with `--log-file`.